A game studio sells a dialogue-writing tool to other studios and wants them to pay for their own Claude usage. Its platform engineer worries that the back end's token issuer is an uncommon one and that she'll have to migrate to a big-name vendor first.

What counts is whether the issuer is an OpenID Connect issuer. For Linked billing on Claude Platform OAuth, a product's back end can authenticate its requests to `auth.claude.com` with a token from its own identity provider, through Workload Identity Federation. Any OpenID Connect issuer works, so hers can stay if it is one. Anthropic also provides guides for common identity providers.

The tool needs an OAuth app alongside the identity provider. Claude Platform OAuth is in beta, and its endpoints, parameters, and behavior can change.